**Do scheduled deployments stay off after I unpause an agent? This is a self-hosted Claude Managed Agents server.**

No. While the agent is paused, the server refuses new sessions for it, but that block lasts only as long as the pause. After you unpause the agent, its scheduled deployments go back to starting sessions.

Review the agent's scheduled deployments before you send the unpause request. For any that shouldn't run, pause the deployment or archive it. If you skip this review, a schedule you forgot about can start a new session once the agent's `status.type` is `active` again.